Leila's front-end team at a travel agency has standardised on Node.js 20. She adds a step that runs Claude Code to a GitHub workflow, looks through the step's inputs for a version option, and finds none.

In the Claude Code Base Action (`anthropics/claude-code-base-action`), the Node.js version is chosen with an environment variable called `NODE_VERSION`. It takes values such as '18.x', '20.x' or '22.x', and when it is not set the action uses '18.x'. Leila sets it in the step's `env` block, next to the `with` block that holds the inputs:

```yaml
- name: Run Claude Code with Node.js 20
  uses: anthropics/claude-code-base-action@beta
  env:
    NODE_VERSION: "20.x"
  with:
    prompt: "Your prompt here"
    anthropic_api_key: ${{ secrets.ANTHROPIC_API_KEY }}
```